A partner at a systems integration firm has no software product to sell. His firm's work is advising clients and deploying technology for them, and he wants organizations that use Claude to be able to find it.

His path into the Claude Marketplace is the Claude Partner Network. Anthropic's announcement of September 23, 2026 says that firms offering consulting or systems integration join the network to appear in the marketplace, where Claude customers can find and connect with them.

On the customer side, these firms are called service partners. Customers turn to them to build an AI strategy and to roll Claude out across an organization. Accenture, Boston Consulting Group and Deloitte are the examples Anthropic gave. The other two paths, creating a connector or plugin and applying to list a Claude-powered agent or product, are for companies with different offerings.